**How many memory stores can one Managed Agents session have, and why would I want more than one?**

A Claude Managed Agents session can attach at most 8 memory stores (public beta collections of text documents that persist across sessions). Split memory into several stores when its slices have different owners or lifecycles. A common pairing is a read-only shared-reference store plus a read-write per-user store, shown here in Python:

```python
session = client.beta.sessions.create(
    agent=agent.id,
    environment_id=environment.id,
    resources=[
        {"type": "memory_store", "memory_store_id": shared.id, "access": "read_only"},
        {"type": "memory_store", "memory_store_id": per_user.id, "access": "read_write"},
    ],
)
```

Here `shared` and `per_user` are stores you created earlier. Another arrangement keeps one store per end-user, team or project while all of them share a single agent config.